**Stored name: how it lets a former repository name through in Claude Tag**

A stored name is the repository name a Bundle recorded at the last change to the list holding it. Suppose another repository took a renamed repository's former name and you're allowed to add it. Update Bundle Repositories (Claude Tag API beta, Claude Enterprise only) accepts that name if the list changed after the rename, so the new name is stored; if two renames passed with no stored-name update and you send the middle name; or if you also send the current name. The name's new holder gains access, and a renamed repository you omitted is removed.